AT&T announced in September 2024 that it planned to proceed with removing the decommissioned lead cables from Lake Tahoe, just days after the first regulatory authorization came through. The company finished the physical removal of over six miles of lead cable in November 2024, and the work took less than two weeks. Anthropic's case study on the Tahoe Lead Removal Project, the community group that used Claude to press for removal, says this ended a 70-year environmental issue.